The secret store behind a travel-itinerary builder is sometimes slow, and the developer computes each agency's token expiry at the moment the write succeeds. Any delay makes the saved time later than it should be.

For Linked billing, a beta feature of Claude Platform OAuth in which each customer has their own tokens, the count starts when the refresh request was sent. The response supplies two durations: `expires_in` for the access token and `refresh_token_expires_in` for the refresh token. In Python, with `request` as the refresh body:

```python
import time
import httpx2

issued_at = int(time.time())
response = httpx2.post(
    "https://auth.claude.com/v1/oauth/token",
    json=request,
    timeout=httpx2.Timeout(10, connect=2),
)
body = response.json()
expires_at = issued_at + body["expires_in"]
refresh_expires_at = issued_at + body["refresh_token_expires_in"]
```

Taking `issued_at` before the call keeps network and storage delays out of both values, which are Unix seconds.